**Reference card: unfamiliar data in an Inference hooks frame**

Anthropic extends the Inference hooks protocol (Claude Enterprise only) in ways that leave a correctly written AI security server working. That server is the HTTPS service returning allow or deny verdicts, and a frame is a request it receives. The governing rule is to use the fields the server understands, skip what it doesn't, and never turn a request away because a field or block type is unrecognized.

| The server meets | It should |
| --- | --- |
| An unknown field anywhere in the frame | Ignore it |
| An unknown key in `metadata` | Ignore it |
| A new `source.application` value | Ignore it |
| A new `source.client` value | Read it as `null` |
| An unrecognized `reason` value | Read it as `null` |
| A `content` object of unrecognized `type` | Treat it as `not_sent` |
| A `sensitivity_labels` object of unrecognized `type` | Treat it as `not_checked` |
| A content block of unrecognized `type` | Ignore it |
| A label of unrecognized `type` | Ignore it, and expect no field but `type` |
| A new `actor.type` value | Ignore it, and expect no field but `type` |
| A message whose `role` isn't `user` or `assistant` | Ignore it |

Two points need care.

`actor` is a union discriminated on `type`. The only kind sent today is `"user"`, so check `type` before reading any other actor field; code that assumes the user shape can break on a future kind.

The first row has an exception. The arguments of a tool, carried in `input`, aren't part of the protocol's field set. A scanner that filtered them as unknown fields would leave them uninspected, so scan them in full.